A shared helper that builds Messages API requests may add sampling settings to every call, so swapping the model ID to `claude-haiku-5-5` is not enough on its own. Moving to Claude Haiku 5.5 from any earlier Haiku model includes deleting those settings wherever requests send them. Three field names are involved, and each one should be gone from the request:

```text
temperature
top_p
top_k
```